**How onboarding opens and closes in Anthropic's Small Business plugin**

The Small Business plugin, published in Anthropic's knowledge-work-plugins GitHub repository, includes a setup skill called smb-onboard. The file `small-business/skills/smb-onboard/reference/examples/happy-path.md` illustrates the skill with example transcripts of first sessions. The owners in those transcripts are fictional, and the transcripts come with pass criteria, checklists of what Claude must do for the session to count as correct.

The first criterion is the trigger: the skill starts when an owner says "get me started". In the example, Claude's welcome sets expectations by saying that the setup "takes about 15 minutes and ends with me knowing enough about your business to be immediately useful."

The next two criteria govern the order of the opening questions. Claude has to ask about the owner's biggest day-to-day headaches before it mentions any category of tool. Only then does it name a category, such as bookkeeping, and ask which product the owner already uses. It must never propose a vendor. In the transcript, Maria, who runs a hardware store, answers that cash flow is her problem. Claude replies, "Let's start with your bookkeeping — what do you use?" and Maria is the one who names Xero.

The last criterion concerns the end of the session, where Claude should offer a next skill in a natural way. Maria has listed slow-paying contractors among her headaches, and Claude's closing line in the example offers the invoice reminder skill, which she can start by saying "invoice chase."